A Claude Code plugin can load in five ways, and each has its own heading in the plugin listing. A marketplace install goes under `Installed plugins:`. One found in a skills directory goes under `Skills-directory plugins (.claude/skills/*):`, and one from your claude.ai account under `Synced from claude.ai`. Plugins loaded by flag in the same command appear under `Session-only plugins (--plugin-dir / --plugin-url):`. Those built into Claude Code appear under `Built-in plugins:`, on v2.1.332 or later only. This grouping is the human-readable output of `claude plugin list`.

```bash
claude plugin list
```